**The `typ` header and signature of a workload authorization grant**

`typ` must read `oauth-wag+jwt` on every workload authorization grant, the JWT that a self-hosted Claude Managed Agents deployment trades for an access token. It follows the Workload Authorization Grant draft specification.

```json
{ "typ": "oauth-wag+jwt" }
```

The authorization server also verifies the signature, which has to be `RS256`, `ES256`, `ES384`, or `ES512` under the key set that it trusts for `iss`. A grant or client assertion that is self-signed must fail on its signature.